A plugin that Claude Desktop mounts by path can lose its `allowed-tools` as of Claude Code 2.1.305. This happens under one condition, which depends on the managed settings of the user's organization. Path-mounted plugins stop retaining their `allowed-tools` when those managed settings set `allowManagedPermissionRulesOnly`, per Anthropic's changelog for that version.